HTTP 404 from a Claude Managed Agents (beta) stream request signals a wrong path, a wrong ID, or a request with no managed-agents beta header at all. The header, `managed-agents-2026-04-01`, matters because the session thread endpoints are beta-gated and do not exist without it. On paths, note that `/events/stream` exists only at the session level, so `/threads/{thread_id}/events/stream` is not an endpoint. The two valid forms are:

```
GET /v1/sessions/{session_id}/events/stream
GET /v1/sessions/{session_id}/threads/{thread_id}/stream
```